An at-risk account, an expiring trial or an expansion opportunity is flagged at the very top of a rep's weekly briefing, in a week overview. The same overview names meetings that call for special preparation or executive involvement and states how many external calls there are, with estimated time. The meetings follow in one document, ordered by date and time. Claude produces this layout under the weekly-prep-brief skill of the Common Room plugin.